A Claude artifact, an output such as a design, deck, doc or dashboard, can be started in two places. One is any conversation with Claude: describe what is wanted, optionally using the composer's Output menu to pick a design, slides or a doc. The other is the Artifacts tab, where the user picks a design, deck or doc and describes the need. Those three types require a paid plan with the experiences turned on, by the admin too on Team and Enterprise. Claude uses the context it already has: shared files, the conversation so far, project knowledge and connected tools.